At a coworking space, operations lead Noor wants a small admin page for managing the labels used on meeting rooms: viewing them all, making new ones, renaming and removing them. Her contractor asks which permissions to request.

Those labels are Zoom Rooms Tags, and each action has its own granular OAuth scope, meaning a permission string listed for a specific API endpoint. The Zoom plugin's scopes reference in Anthropic's `knowledge-work-plugins` repository gives:

| Endpoint | Scope |
|---|---|
| List all Zoom Room Tags | `zoom_rooms:read:list_tags:admin` |
| Create a new Zoom Rooms Tag | `zoom_rooms:write:tag:admin` |
| Edit Tag | `zoom_rooms:update:tag:admin` |
| Delete Tag | `zoom_rooms:delete:tag:admin` |

All Zoom Rooms Tags endpoints are listed with `:admin` scopes only, and no `:master` variant appears for them. The contractor should request these four strings exactly as written, noting that the list call uses the resource name `list_tags` while the other three use `tag`.